A telemetry destination in the Claude API is an OpenTelemetry endpoint registered for an organization with `POST /v1/organizations/telemetry_destinations`. As soon as it is created, its state is `enabled`. Each organization is limited to 10 destinations. Disabled destinations are part of that count, so an organization with seven enabled and three disabled destinations has already reached the limit.